The head of a hospital quality program is comparing vendors and asks a practical question: once one of the people reading charts spots a field being pulled incorrectly, how long until the fix reaches production?

For Carta Healthcare's Lighthouse, a platform that uses Claude to extract clinical registry data from patient records, Anthropic's April 8, 2026 article in the "How startups build with Claude" series gives the answer as the same day. Carta Healthcare takes the clinical abstractor's explanation of the extraction problem, turns it into a revised prompt, and ships that revision within the day. The article credits this to Carta Healthcare having prioritized context engineering early on. Context engineering is the work of deciding what information the model receives, what is left out, and in what order, such as the right documents and the right time window for each question.